**Shared CI runner, `ANTHROPIC_AUTH_TOKEN` already set by another team's job. Could that override the credentials of my C# client for Claude Models on Google Cloud (Anthropic managed)?**

It can't. The SDK clients for this platform (in beta), including `AnthropicGoogleCloudClient` in C#, ignore `ANTHROPIC_AUTH_TOKEN`, `ANTHROPIC_API_KEY` and `ANTHROPIC_BASE_URL`. Setting any of the three changes nothing.

```csharp
using Anthropic.GoogleCloud;

var client = new AnthropicGoogleCloudClient();
```

This client authenticates with a Google access token from Application Default Credentials and builds its endpoint from the project, workspace ID and location.

The `ant` CLI behaves differently. There, `ANTHROPIC_API_KEY` and `ANTHROPIC_AUTH_TOKEN` outrank the Google Cloud settings, so unset them before running `ant` on that runner, then check with `ant auth status` that `Google Cloud` is the active credential.